**Q: Since I can roll files back with checkpointing anyway, how do I let the agent edit without prompting for each change?**

Set the permission mode to `acceptEdits`. In the Claude Agent SDK, that mode approves the agent's file edits without a prompt, and you can use it together with file checkpointing:

```python
options = ClaudeAgentOptions(
    enable_file_checkpointing=True,
    permission_mode="acceptEdits",
    extra_args={"replay-user-messages": None},
)
```

In TypeScript the equivalent is `permissionMode: "acceptEdits"` alongside `enableFileCheckpointing: true`. The two settings have separate jobs: `acceptEdits` handles approval, and checkpointing tracks changes for rewinding. Keep the limits of a rewind in mind, because subagent edits aren't tracked, and Bash changes aren't undone unless a tool such as Write or Edit had modified that file in the main conversation.